Accounts, master accounts, account owners and profiles each have a listing tool named for them: `schwab-as-list-accounts`, `schwab-as-list-master-accounts`, `schwab-as-list-account-owners` and `schwab-as-list-profiles`. Further tools are `schwab-as-list-balances`, `schwab-as-list-positions` and `schwab-as-list-rgl-transactions`, along with `schwab-as-list-alerts`, `schwab-as-list-alert-details` and `schwab-as-list-client-inquiries`. All ten are among the list tools of the Schwab Advisor Services connector, through which advisors bring Schwab Advisor Center® information to Claude on a read-only basis.